Mateo owns the Datadog account at an online bookshop. A coworker asked him for an API key so that Claude can read metrics from Slack, and he replied with two questions: who will be using this key, and where does it get applied?

In Claude Tag, the key becomes a connector, which is Claude's own credential for one tool. It is used by an org-managed agent: admin-added connectors belong to the agent identity, not to any person. The credential is injected at a network proxy, and that proxy sits outside the agent's sandbox. Scoping still matters, because anyone in a channel where the connector applies can use the key through Claude. Mateo creates a Datadog service account for the agent, gives it a read-only role, and sends its API key to his coworker through the company's secrets channel.